**Q: Our internal search server's logs sometimes show the same query from Claude Desktop two or three times in a row. Is that a bug?**

Retries can explain it. Claude Desktop on third-party (3P), version 20.10192.0 or later, can resend a search when the built-in `websearch` server uses `provider: "custom"` and the server at `customUrl` fails in one of three ways: it doesn't answer within the 15-second limit, it returns `429`, or it returns a 5xx status. The app can then send the same search up to two more times within 30 seconds, so one search can produce as many as three requests. Check whether the first request in each group timed out or got one of those statuses.